**Exercise and solution: one cURL call, three tools off**

*Task.* Using only a shell and cURL, create a Claude Managed Agents agent called "Restricted Agent" on the model `claude-opus-5-6`. It should have the agent toolset with the `auto` permission policy, without `bash` and without any web tool. Decide how many toolset entries you need before reading on.

*Solution.* One entry of type `agent_toolset_20260401` is enough, because its `configs` array can list several tools to disable.

```bash
curl -X POST https://api.anthropic.com/v1/agents \
  -H "Content-Type: application/json" \
  -H "x-api-key: $ANTHROPIC_API_KEY" \
  -H "anthropic-version: 2026-10-21" \
  -H "anthropic-beta: managed-agents-2026-04-01" \
  -d '{
    "name": "Restricted Agent",
    "model": "claude-opus-5-6",
    "tools": [
      {
        "type": "agent_toolset_20260401",
        "default_config": { "enabled": true, "permission_policy": { "type": "auto" } },
        "configs": [
          { "name": "bash", "enabled": false },
          { "name": "web_fetch", "enabled": false },
          { "name": "web_search", "enabled": false }
        ]
      }
    ]
  }'
```

*Marking notes.*

- All four headers should be present: the JSON content type, the API key, the version `2026-10-21`, and the beta header `managed-agents-2026-04-01`.
- "No web tool" takes two lines. An answer that lists only `web_search` has said nothing about `web_fetch`, which is a tool of its own with its own item in `configs`.
- With `auto`, a call may pause for approval. If no one is watching the run, answer `deny`, and never approve every pause with `allow`.

*Follow-up.* Suppose the job turns out to need the web. Which characters change? The `false` on `web_fetch`, `web_search` or both becomes `true`. Make that change only when the described job requires it; an open-ended job keeps both off.